**Future, active or next-30-day Zoom meetings**

Three different views of a user's Zoom meetings are described in the meeting-lifecycle example of the partner-built Zoom plugin for Claude. For meetings falling within the next 30 days, the value is `upcoming`. For meetings in progress right now, it is `live`. For future meetings, it is `scheduled`. All three are values of the `type` query parameter on Zoom's list-meetings request, which the example sends to `https://api.zoom.us/v2/users/me/meetings`.

```
type=upcoming
type=live
type=scheduled
```